# Forum thread: "The Admin API list is missing my older bucket records"

**Question.** We use customer-owned storage with Enterprise Frontier Safeguards (EFS, beta). My script calls `GET /v1/organizations/external_storage` once, and an older bucket that I registered isn't in the response. I have its ID. Where is it, and how do I tell what state it's in?

**Answer.** Check whether you read only the first page. The endpoint returns the newest records first, 20 per page by default. Pass the response's `next_page` value as `?page=` to continue, or pass `?limit=` to get up to 1,000 per page.

Since you know the ID, you can fetch the External Storage (Anthropic's record of the bucket) directly. With the Python SDK:

```python
client = anthropic.Anthropic()

storage = client.beta.organization.external_storage.retrieve(
    "estrg_01SDCCSbTxrXDpWc1phhtcfK"
)

print(f"status: {storage.status.type}")
```

One of four values comes back, each with a matching label under **Storage destinations** in the Claude Console:

- `pending_configuration` (Needs setup) means that the bucket was registered and hasn't been activated.
- `available` (Ready) means that it is activated and no workspace uses it.
- `active` (Active) means that one or more workspaces are set to use it.
- `draining` (Draining) means that a workspace used it earlier and none does now.

**Follow-up.** It says `draining`. Can I delete the bucket?

**Answer.** Not on the strength of that status. Keep a `draining` bucket, and keep Anthropic's access to it. Be careful with `active` on your other records too: it describes a workspace setting and can show before objects arrive in the bucket.